A genealogy app lets users ask Claude to trace a family through archive records, one lookup after another. The Java developer needs a Stop button, plus a ceiling on how many rounds a search can take.

Both controls exist in the Claude SDK's beta tool runner, the iterable that runs tools and yields Claude's messages. By default it keeps looping until Claude sends a message that contains no tool use. Setting the optional `max_iterations` cap, which is `.maxIterations()` in Java, ends the loop once that limit is reached. A `break` statement ends it at any iteration, which suits the Stop button.

Here `runner` is a `BetaToolRunner` from `client.beta().messages().toolRunner(...)`, and `stopPressed()` is the app's own method:

```java
for (BetaMessage message : runner) {
    IO.println(message);
    if (stopPressed()) {
        break;
    }
}
```